The athenahealth (beta) listing on the Claude marketplace sets a limit on Claude's role once a medical record is linked through the athenaPatient MCP connector. According to the listing, Claude helps users understand the records they already have. It states that Claude "doesn't diagnose conditions or make clinical decisions," and that Claude always points the user back to their care team for medical advice.